**Setting Claude Code variables without touching the shell**

You can give Claude Code environment variables through a settings file instead of exporting them in a terminal. Open a `settings.json` file such as `~/.claude/settings.json`, making a new one if none exists, and list each variable with its value inside an object named `env`:

```json
{"env": {"API_TIMEOUT_MS": "1200000", "BASH_DEFAULT_TIMEOUT_MS": "300000"}}
```

Here both numeric values are written as quoted strings. Anything under `env` is then in effect on each run of `claude`.